**`/ultrareview` in Claude Code**

`/ultrareview [PR or branch]` runs a deep, multi-agent code review in a cloud sandbox. It is an alias; the preferred invocation in Claude Code is `/code-review ultra`. Pass a PR reference to review that pull request, or pass a base branch or commit to change the comparison base. Pro, Max and Ultra plans include 3 free runs, after which the review requires usage credits.

```
/code-review ultra
/ultrareview
```